Before each catering job, a recipe-costing app uploads supplier price sheets to the Claude API and then starts a Claude Managed Agents (beta) session to work on them. Its developer assumed that uploads count toward the 300 creates per minute, and subtracts each upload from the number of sessions the app may start.

That subtraction is unnecessary. The Files and Skills endpoints use the standard tier-based rate limits of the Claude API. The Managed Agents per-organization requests-per-minute (RPM) limits cover other groups: 300 RPM for create operations on Agents, Sessions and Vaults, 600 RPM for other operations on those resources, and 60 RPM with at most 5 concurrent for Environments.

The app should pace its Files and Skills calls by the organization's tier limits and pace session creation by the 300 RPM figure. The Files and Skills APIs are also out of beta and need no beta header.